**Q: I thought Claude Code on Bedrock always sticks to my regional inference profile. Can a request really end up on `global.`?**

Yes. On the Amazon Bedrock Invoke API, Claude Code can keep an older model version under a regional prefix, but requests can still go to a `global.` inference profile. Examples of when this happens:

* You, or your settings, choose a later model version by its Anthropic model ID.
* Your account lists Opus 5.5 and 5.6, or Sonnet 4.5 and 5.6, under `global.` only.
* The startup model checks time out and your prefix is not an EU or Asia Pacific one.

For control over the prefix in terminal sessions, pin a model ID that carries the prefix you want:

```bash
export ANTHROPIC_DEFAULT_SONNET_MODEL='us.anthropic.claude-sonnet-4-6'
```